Jonas, a backend developer, had Claude Code hand a large refactor to a subagent, a helper agent that works on a delegated task and reports back. The report read as complete, yet half the files were untouched. The helper had run out of allowed turns.

Claude Code 2.1.246 (August 25, 2026) addressed this confusion. From that release, a subagent that stops at its `maxTurns` limit returns its output marked as partial instead of appearing finished. The result also carries a hint to continue the subagent via `SendMessage`. When Jonas sees a result marked partial, he knows that the turn limit ended the work early, and he can ask Claude to continue that subagent with `SendMessage` so the refactor carries on. He needs 2.1.246 or later to see the marking; `claude --version` shows what he has installed.